With no options set, Ruby code that makes a non-streaming call such as `anthropic.messages.create` gives the request 10 minutes before it times out. The Anthropic Ruby SDK counts timeouts among the errors that it retries by default, so a timed-out request is sent again unless retries have been turned off with `max_retries: 0`. The exception raised on timeout is `Anthropic::Errors::APITimeoutError`.